**`auth` fields on a `wag` credential are fixed**

The `auth` object of a `wag` credential (workload authorization grant, beta in Claude Managed Agents) cannot be updated, whereas `display_name` and `metadata` can. Changing an `auth` value means replacing the credential: record the current values, archive or delete it, and create a new one. Recording comes first because an archived `wag` credential has no value for `scope`, `aud_tenant` or `issuer`. In C# and Go the object is named `Auth`.